**Q: Do I have to connect my notes or turn on search before Claude can help with gift ideas?**

No. Brainstorming gifts with Claude needs no required context or setup. Open a conversation, describe the people you're shopping for, and ask for ideas.

There are optional additions that help. Web search lets Claude find specific products and check local store availability. In Claude for Desktop on a Mac, the extensions Read and Write Apple Notes and Read and Send iMessages let Claude look through your notes and messages for gift hints you've forgotten. You can skip all of these and still get a list, and the more detail you share about each person, the more specific Claude's suggestions become.